**Delete Code Artifact (Claude Compliance API)**

Delete Code Artifact is the Claude Compliance API endpoint at `DELETE /v1/compliance/apps/code/artifacts/{artifact_id}`. Calling it permanently deletes the Code Artifact named by `artifact_id`, together with every version of that Artifact. The operation is destructive and cannot be undone, so neither the Artifact nor any of its versions can be restored by reversing the call.

```
DELETE /v1/compliance/apps/code/artifacts/{artifact_id}
```